A QuickDesign user does not need to choose between the terminal and the browser, because both routes can be connected at once. One identity and one credit pool sit behind them, the requests land on the same backend BFF, and the tools on offer are mostly, though not entirely, the same. This claim comes from the quickdesign skill's MCP reference in anthropics/claude-plugins-community, which names the two routes the CLI path (the `quickdesign` binary) and the MCP path (the remote MCP server).